A security engineer suspects a clever user could slip past the gateway by sending his own list of approved Claude for Government accounts. Everyday traffic looks normal either way, so she needs a targeted test.

The list is the `Anthropic-Allowed-Tenant-Ids` header behind Claude for Government's tenant restriction, and the proxy must overwrite any client-supplied copy rather than append to it. To check, she sets the proxy's allowlist to a tenant ID the agency does not own, then has a test client send its own `Anthropic-Allowed-Tenant-Ids` header containing the agency's real tenant ID. The status code gives the verdict:

- **403** is correct: the proxy's value won.
- **400** means two headers reached the server.
- **200** means the client's value reached the server.

On 400 or 200, she should switch the rule to a "set" or "overwrite" action that removes and replaces the header.